**Our firm spends most of the day in Word and Outlook. Am I right that there's a Claude product for that, apart from the chat one?**

Yes. Anthropic's guide "Claude for the legal industry" names Claude for Microsoft 365 as the product for the hours spent in Word, Excel, PowerPoint and Outlook. It is one of three Claude products that the guide's foreword says legal teams and law firms can use. Claude itself is the one for chat and research. The remaining product, Claude Cowork, is meant for matter-level work that runs across files and apps.